"Launch multi-agent swarm" is a Claude Code slash command from the multi-agent-swarm plugin. The command-development skill in Anthropic's plugin-dev plugin, published in the GitHub repository anthropics/claude-plugins-official, presents it as a real-world example of an interactive command, meaning one that puts questions to the user while it runs. Its YAML frontmatter holds two fields:

```markdown
---
description: Launch multi-agent swarm
allowed-tools: AskUserQuestion, Read, Write, Bash
---
```

The `allowed-tools` field names four tools, with AskUserQuestion listed first.